Why would the employment-legal setup interview question a deadline I gave it? It's only setup.

Setup is where an error gets locked in. The employment-legal plugin in anthropics/claude-for-legal stores your practice profile in its CLAUDE.md configuration file, and every command in the plugin reads from that file. The cold-start-interview skill explains that a wrong fact written into CLAUDE.md propagates into every future output, so a mistaken deadline would keep resurfacing. For that reason the skill calls catching such a fact during setup "one of the highest-leverage moments in the product," and it has Claude raise a conflicting deadline for your confirmation before saving it.